Skew, duplicates, truncation and broken rows in an eval's task set can be caught cheaply and exhaustively however large the set is. A short script does it by loading all tasks and reporting duplicate rates (exact and near), balance across labels or categories, length distributions for prompts and expected answers where these apply, schema validity, counts of missing fields, and malformed rows. Because each eval stores tasks differently, the script is written after looking at two or three rows. The eval-audit-and-sweep skill in `anthropics/cwc-workshops` calls this step Tier 1.